**I keep started calls in an in-memory dict. Good enough for a Managed Agents client with async tools?**

Memory isn't enough, because the record has to outlive your client. With async tools in Claude Managed Agents (beta), you answer each tool call when its event arrives on an open stream, and that stream can end early. It can drop, and the server can also end it with no error after several minutes without an event.

Make two writes to durable storage. Record each call's ID before you start the call, and record its result before you send it. When the stream ends, reconnect to the session. The saved IDs help you run each call only once, and the saved results are there to send if they haven't gone out.